**Why a Claude cost search does not start with the smallest model**

Suppose an eval-driven cost search begins with the lowest Claude model tier at low effort and that cell fails the quality floor. The next move could be a higher tier or higher effort, and picking between them requires testing both. Starting at low effort on the highest cost-plausible new-generation tier avoids the fork: passing leads down a tier, failing leads to more effort. That top-left corner of the model × effort grid is the staircase walk's entry cell.